At a business software vendor, sales says "customer" and means a paying company, while support says "customer" and means a single login. The revenue operations manager wants each meaning recorded so that Claude can tell them apart in queries.

Entity documentation is the place for this in skills generated by data-context-extractor, a skill in the data plugin of Anthropic's anthropics/knowledge-work-plugins repository. An entity is a business object such as a user, account or organization. Under the skill's Reference File Standards, entity documentation should include:

- **Entity Name**: what it is called
- **Definition**: what it represents in the business
- **Primary Table**: where to find the entity
- **ID Field(s)**: how to identify it
- **Relationships**: how it relates to other entities
- **Common Filters**: standard exclusions, such as internal and test

The paying company and the login would each be described with these six items.